An internal dashboard for a fitness coaching app should flag the turns where a long chat was condensed. The developer has been guessing by comparing history lengths between requests.

No guessing is needed with threshold compaction, the beta Messages API feature enabled by the `compact-2026-01-12` header and a `compact_20260112` edit. When it is triggered, the assistant response opens with a block of type `compaction`, whose `content` holds the summary. If the request doesn't pause after compaction, ordinary blocks such as `text` come next:

```json
{
  "content": [
    {
      "type": "compaction",
      "content": "Summary of the conversation: The user is training for a 10K race..."
    },
    {
      "type": "text",
      "text": "Based on our conversation so far..."
    }
  ]
}
```

The dashboard can look for that block type at the start of each response, and treat `null` content as a turn where nothing was compacted. A summary can include confidential values, so it should not be shown to end users.